The Tella connector lets Claude add visual and audio finishing to videos in Tella, a recording and sharing tool. Its Claude marketplace listing refers to this finishing as "Tella's signature polish." On the visual side, Claude can apply automatic zooms, camera and screen layouts, backgrounds, blurs, highlights and overlays. For audio, it can add background music and sound effects.